A one-line reply does not mean one line's worth of output tokens. When Anthropic compared final-answer formats on a triage job in August 2026, around one Claude Sonnet 5 response in two carried something besides the answer, and it was tallied as output. That content was thinking, which ran at the model's default because the requests said nothing about a thinking setting.